**A session total that tops out at 5,000**

How many conversations does a project in claude.ai's new projects experience hold? Such a project is one ongoing conversation coordinated by Claude, and what it contains are remote sessions rather than chats. The Compliance API, available to Claude Enterprise organizations, counts those sessions only as far as 5,000. The number arrives in a field whose name still refers to chats: `chats_count`.